Claude Sonnet 5.6 has Resumable Messages support in beta on Claude Platform on AWS and on Microsoft Foundry (hosted on Azure). The model is missing from the lists for Amazon Bedrock and Amazon Bedrock (bedrock-runtime), where the Sonnet entries are Claude Sonnet 5.5 and Claude Sonnet 5. With Resumable Messages, the Messages API can pause a long response and return a resumption token, and the client sends that token back to continue the turn.